**A teammate changed our Claude agent's cache markers to one hour "for safety." Each turn takes about 40 seconds. Keep or revert?**

Revert it. In an agent loop whose turns generate in well under 5 minutes, every request reads the prompt cache entry and refreshes its timer, so the default 5-minute TTL (time to live) never runs out. Continuous traffic on a shared prefix works the same way. The 1-hour option adds nothing here except the doubled write price: a 1-hour write costs 2× base input price, against 1.25× for a 5-minute write. The 5-minute TTL is strictly cheaper for this pattern.

```json
"cache_control": {"type": "ephemeral"}
```

Omitting `ttl` selects 5 minutes. Reconsider only if requests sharing the prefix begin to start 5 or more minutes apart.